A courier company's route-explanation service on Compute Engine already presents Google-signed tokens to a partner's mapping backend. Its developer wonders whether a token meant for the mapping partner could also be traded for Claude API access, and wants that path closed.

Under Workload Identity Federation (WIF), a federation rule determines which Google identity tokens Anthropic exchanges for an access token. Each token names its intended consumer in the `aud` claim. Pinning `audience` in the rule's `match` block makes the rule reject tokens issued for other consumers.

The pinned value must be exactly what the workload requests from the metadata server. For this request:

```text
GET http://metadata.google.internal/computeMetadata/v1/instance/service-accounts/default/identity?audience=https://api.anthropic.com&format=full
Metadata-Flavor: Google
```

the rule carries:

```json
"audience": "https://api.anthropic.com"
```

Decoding a token from inside the workload confirms that `aud` agrees with the rule. The audience check complements exact matches on `claims.sub` and `claims.email`.